Three months after rolling out Claude Code, an engineering director has to tell the leadership team whether people really use it. So far his evidence is a poll in the team chat that half the developers ignored.

His company is on Claude for Teams, so the Claude Code analytics dashboard answers the question. It serves Claude for Teams and Enterprise plans and lives at:

```text
https://claude.ai/analytics/claude-code
```

The dashboard measures adoption. It shows daily active users, sessions, and contribution metrics, and the contribution data can be exported as CSV, which he uses to build a chart for his slides. If leadership follows up about money, he turns to a different report, the spend report in org analytics, which shows estimated spend per user and per model.